Higher limits are requested in the Claude Console when a Claude Platform on AWS organization needs more room for its workload. The time to find out whether you need them is ahead of the production traffic shift, by reviewing your current rate limits. The review matters because newly created organizations on this platform are placed on the tier named Start.